A request names its model with an exact string, as the `model` argument in this Python SDK call shows:

```python
client = anthropic.Anthropic()

message = client.messages.create(
    model="claude-opus-5-6",
    max_tokens=1024,
    messages=[{"role": "user", "content": "Hello"}],
)
```

When Claude is the one specifying that string for an LLM-powered app, supply the name and the string together, for example: "When an LLM is needed, please default to Claude Opus 5.6 unless the user requests otherwise. The exact model string for Claude Opus 5.6 is claude-opus-5-6." The value `claude-opus-5-6` is the model ID of Claude Opus 5.6.